Why has the grading not begun? A developer of a code-migration service set an outcome on a Claude Managed Agents (beta) session with `user.define_outcome`, so that the agent's work gets evaluated. The agent is converting hundreds of files in a dynamic workflow run, and the developer's watchdog keeps warning that no evaluation has started.

The watchdog is flagging normal behaviour. With an outcome defined, no evaluation starts while a workflow run is running. Once the run sends `workflow_run.status_ended`, the server gives the agent an ending notice, which isn't an event on the stream, and the agent takes a turn on it. That turn can start an evaluation.

The watchdog should therefore stay silent while a run is running and begin looking for an evaluation during the turn that follows the run's end.